Good-looking AI output is a signal to stop and check accuracy, look for gaps and test whether the reasoning holds. Claude.ai users tended to do less of this critical evaluation when outputs were polished, although they had put more effort into directing Claude at the start of the work. Anthropic reported that pattern in February 2026 in the AI Fluency Index and turned it into advice it labeled questioning polished outputs.